A bakery owner keeps her business account with Qonto and already uses Claude to draft supplier emails. She wonders whether she can deal with the company's money in the same conversation, without switching to another app each time.

The Claude marketplace lists a plugin for this, named Qonto, at claude.com/marketplace/plugins/qonto. Its tagline is "Manage your Qonto business finances from Claude." The connection behind it is called Qonto MCP, and it brings the user's business account into Claude.

To set it up, she opens the listing and selects "Add to Claude," which opens in a new tab. After the connection is in place, Claude can work with her Qonto business account, and each action runs with the access she already has in the Qonto app.